**Retry behavior for `402` in Claude Desktop**

A `402` response, the status that an LLM gateway returns to block a user at a spend limit, isn't retried by Claude Desktop. The block doesn't end the user's session. As soon as the gateway accepts requests again, the next message that the user sends in that same session goes through.